How much software would a surveying firm have to write so that field crews can query its private parcel-map server from claude.ai? The firm's lone developer has started sketching a custom relay service and dreads maintaining it.

With an MCP tunnel in Claude Enterprise, the piece inside the network comes ready-made. A tunnel lets members use a private Model Context Protocol (MCP) server as a custom connector, and its tunnel stack is a few containers from Anthropic's published images. One deployment of that stack, in a cluster or on a host, is called an install. A typical install has three parts: `tunnel-client`, `mcp-proxy` and `setup`.

Where the firm runs the stack decides the method: Helm on Kubernetes, or Docker Compose on a Linux host. Tunnels require the Enterprise plan, and Anthropic must first enable them for the organization.